Kofi builds an agent that connects to a third-party Model Context Protocol (MCP) server. Midway through a session, a tool call that worked earlier fails with an error saying the parameters are invalid. His cached tool list still has several minutes of life left, so his code keeps retrying with the same arguments.

Early refreshing is permitted here. MCP proposal SEP-2549 (created 2026-04-09, Final) gives results a `ttlMs` value, the milliseconds for which they may be considered fresh, yet clients MAY re-fetch before it expires if they have reason to believe the data has changed. The proposal's examples are unexpected tool call errors indicating that the method was not found or that the parameters were invalid. Kofi changes his error handler to call `tools/list` again on those errors and replace the cached copy. He confirms the details in the current MCP specification, since SEP-2549 is a historical record.